**Q: I want my app to react when transcription changes state, captions get toggled, or the spoken language switches. Which Zoom Meeting SDK callbacks on Windows cover those?**

Each of those changes has its own callback on `IClosedCaptionControllerEvent`, the caption event interface in the Zoom Windows Meeting SDK. These declarations come from the Windows captions guide in the Zoom plugin, a partner-built Claude plugin in Anthropic's knowledge-work-plugins repository:

```cpp
virtual void onLiveTranscriptionStatus(
    ZOOMSDK::SDKLiveTranscriptionStatus status
) override;

virtual void onCaptionStatusChanged(bool bEnabled) override;

virtual void onSpokenLanguageChanged(
    ZOOMSDK::ILiveTranscriptionLanguage* spokenLanguage
) override;
```

When live transcription status changes, `onLiveTranscriptionStatus` is called with an `SDKLiveTranscriptionStatus` value. A change in the caption enable status triggers `onCaptionStatusChanged`, which receives the boolean `bEnabled`. For a change of spoken language, `onSpokenLanguageChanged` is called with an `ILiveTranscriptionLanguage*` named `spokenLanguage`.